Sonnet 4.6, Sonnet 4.5 and Sonnet 4 form one price group on Claude's Message Batches API: $1.50 / MTok for batch input and $7.50 / MTok for batch output, with MTok meaning million tokens. Two of the three carry a retirement note. Claude Sonnet 4.5 is retired, except on Amazon Bedrock (bedrock-runtime). Claude Sonnet 4 is retired, except on Claude Models on Google Cloud (Google managed). Claude Sonnet 4.6 has no such label.